**I want to see the requests my Rust program sends to the Claude API while debugging. I set `RUST_LOG` and figured that would be enough. What am I missing?**

Probably the subscriber. The Anthropic Rust SDK (beta) emits its logs through the `tracing` crate, and seeing each request and response takes two steps. First, add a subscriber, the component that receives `tracing` output, to your program. One option is this line:

```rust
tracing_subscriber::fmt::init();
```

Second, run the program with the environment variable set as `RUST_LOG=anthropic=debug`. Check that your value matches that exactly. Once the subscriber is installed and the variable is set, the SDK's logs show every request it sends and every response it receives.